**Q: I've put my Anthropic API key in GitHub secrets for the Claude Code Action. What about other tokens and credentials that my workflow uses? How should those be handled?**

Handle them the same way. The setup guide for anthropics/claude-code-action says that its rule about GitHub Actions secrets applies to all sensitive values, and it names API keys, access tokens and credentials. Each one belongs in a secret that the workflow references, following the pattern used for the API key:

```yaml
anthropic_api_key: ${{ secrets.ANTHROPIC_API_KEY }}
```

The guide adds a second recommendation about the tokens themselves: always use short-lived tokens when possible.